Primary Owner Data Exports, Audit Log and Thumbs Feedback are three capabilities that are disabled by default on Claude for Education, Anthropic's commercial product for universities. The settings reflect Anthropic's default approach to this product. They are defaults and can be changed: a university with a legitimate need to access data has its Primary Owner, the designated manager of the organization's accounts and data, reach out to Anthropic support to request and enable access.